# How to Expand ESLint in the `frontend-scaffold-template` React Template

These steps follow the README of `frontend-scaffold-template`, the React + TypeScript + Vite template in Anthropic's repository anthropics/riv2025-long-horizon-coding-agent-demo. That repository is archived and receives no further updates, bug fixes or security patches. The README recommends type-aware ESLint rules when you are developing a production application.

**1. Swap the base rule set.** Take `tseslint.configs.recommended` out of the `extends` array and put `...tseslint.configs.recommendedTypeChecked` in its place. If you want stricter rules, use `...tseslint.configs.strictTypeChecked` instead. For stylistic rules, you may also add `...tseslint.configs.stylisticTypeChecked`.

**2. Point the parser at the TypeScript projects.** The configuration is exported with `tseslint.config([...])`, ignores `dist` through `globalIgnores`, and applies to files matching `**/*.{ts,tsx}`. Under `languageOptions.parserOptions`, `project` lists two tsconfig files and `tsconfigRootDir` is `import.meta.dirname`:

```js
export default tseslint.config([
  globalIgnores(['dist']),
  {
    files: ['**/*.{ts,tsx}'],
    extends: [
      // Other configs...
      ...tseslint.configs.recommendedTypeChecked,
    ],
    languageOptions: {
      parserOptions: {
        project: ['./tsconfig.node.json', './tsconfig.app.json'],
        tsconfigRootDir: import.meta.dirname,
      },
      // other options...
    },
  },
])
```

**3. Add React-specific rules if you want them.** Install `eslint-plugin-react-x` and `eslint-plugin-react-dom`, then import both at the top of `eslint.config.js`:

```js
import reactX from 'eslint-plugin-react-x'
import reactDom from 'eslint-plugin-react-dom'
```

Two more entries then go into the `extends` array. `reactX.configs['recommended-typescript']` enables the lint rules for React, and `reactDom.configs.recommended` enables the lint rules for React DOM.